A developer building a trip-planning assistant wants Claude to look up current information and read web pages, and has started writing a small crawler to do it. The Claude API has server tools for this kind of job: tools that Anthropic runs, such as web search and web fetch, so the developer's code does not execute them.

Learning one server tool carries over to the others, because they share five mechanics:

- the `server_tool_use` block, which records a call in Claude's response
- `pause_turn` continuation, for long-running turns that the API pauses
- turns that mix server tools with client tools (tools that the developer's own code runs)
- Zero Data Retention (ZDR) eligibility
- domain filtering

The trip planner enables a server tool by listing it in the request's `tools` array, here in Python:

```python
tools=[{"type": "web_search_20250305", "name": "web_search", "max_uses": 10}]
```